Priya runs marketing alone at a twelve-person furniture company. On any given day she writes copy, sketches next quarter's plans, checks what rival brands are saying and explains last month's numbers to the owner. She wants one add-on for Claude that handles this spread of work.

The Marketing plugin, listed in the Claude plugin marketplace at claude.com, is aimed at this mix. It is for creating content, planning campaigns and analyzing performance across marketing channels. Its coverage spans five areas: content creation, campaign planning, brand voice management, competitive analysis and performance reporting. Those areas line up with Priya's tasks, including keeping the brand voice consistent, tracking competitors and reporting on what's working.

To get it, she opens its marketplace page at https://claude.com/marketplace/plugins/marketing and chooses "Add to Claude".